**Q: As far as I know, `builtinToolPolicy` only takes whole tool names, so I can't target just curl commands without covering all of Bash. Right?**

That limit was lifted on 2026-08-25. Claude Desktop v1.37937.0 changed `builtinToolPolicy` on third-party (3P) deployments to accept argument-scoped Claude Code permission rules, meaning rules that name a tool plus a pattern for its arguments. For curl, the rule looks like this:

```
Bash(curl *)
```

Bare tool names continue to work alongside such rules. There are two limits to keep in mind. Entries for `WebSearch` and `WebFetch` must remain bare tool names, with no argument scope. And an entry that isn't a usable rule is rejected with a configuration error.